A 400 on a Claude API structured outputs request to Claude Sonnet 5.6 or Claude Opus 5.6 can trace back to metadata added elsewhere. An MCP server's schema, Zod's `.meta()` and Pydantic's `json_schema_extra` can each introduce extra keywords, and the SDKs do not strip them from raw schemas or from tools marked `strict: true`. Both models reject keywords outside JSON Schema, such as a custom `x-order` or OpenAPI's `nullable`.